**Q: My understanding is that a browser tool call can tell me whether the model made it itself or something else made it for the model. True?**

True, when the field is present. Browser tool use blocks in the Claude Platform's beta Messages API, such as `BetaBrowserScreenshotToolUseBlock`, have an optional `caller` field of type `BetaToolUseCaller`. It says which party invoked the tool call: the model directly, or a server tool on its behalf. The same field appears on the blocks for `read_network`, `read_page` and `right_click`, next to `type`, `id`, `input`, `name` and `toolset_name`. Since `caller` is optional, code that reads these blocks should allow for it to be absent.